# Worked example: returning an array from an MCP tool

A Model Context Protocol (MCP) server has a `list_users` tool whose natural result is a list. SEP-2106, a Final proposal created on 2026-01-06, allows `structuredContent`, the JSON value in a tool result, to be an array or a primitive that conforms to the tool's `outputSchema`. The tool declares:

```json
{
  "outputSchema": {
    "type": "array",
    "items": {
      "type": "object",
      "properties": {
        "id": { "type": "string" },
        "name": { "type": "string" }
      },
      "required": ["id", "name"]
    }
  }
}
```

**Step 1: consider older clients.** A client that predates SEP-2106 is compatible with an updated server only when the server returns an object in `structuredContent`. It may reject this array. The same caution applies to inputs: had the tool used `oneOf` in its `inputSchema`, an old client might fail to validate it, because it expects only `type`, `properties` and `required`.

**Step 2: add the text fallback.** A server that puts an array or a primitive in `structuredContent` MUST also emit a `TextContent` block holding the serialized JSON. Clients that do not understand non-object values can read that text instead.

```json
{
  "content": [
    {
      "type": "text",
      "text": "[{\"id\":\"u1\",\"name\":\"Alice\"},{\"id\":\"u2\",\"name\":\"Bob\"}]"
    }
  ],
  "structuredContent": [
    { "id": "u1", "name": "Alice" },
    { "id": "u2", "name": "Bob" }
  ]
}
```

**Step 3: keep validating.** The richer JSON Schema 2020-12 vocabulary does not relax checking. Implementations MUST continue to validate every input and output against the declared schemas, so an entry with no `name` violates this tool's `outputSchema`.

SEP-2106 preserves the design as accepted, and the current MCP specification governs where it has since changed.